A textile manufacturer's pattern-layout assistant launches on Microsoft Foundry (hosted on Azure) and may move elsewhere next year. Fabric cutting plans take minutes to optimize, and operators shouldn't be left staring at a spinner. The developer wants a model that travels well.

Async tools on the Messages API let the app answer the slow call with `status: "running"` in a `tool_result` block, with the wait tool declared in `tools`. Microsoft Foundry (hosted on Azure) has the shortest model list for the feature, seven in all: Claude Haiku 5.5, Claude Sonnet 5, 5.5 and 5.6, and Claude Opus 4.8, 5 and 5.5.

Six of them appear on every other platform that offers async tools. The exception is Claude Sonnet 5.6, which Amazon Bedrock omits. On Amazon Bedrock (bedrock-runtime), support is limited to InvokeModel (not Converse) and is unavailable in AWS GovCloud.